Over several months, a program coordinator at a housing nonprofit saved her recurring reporting routines in Claude's web app, and her organization added some shared ones. Now she is starting to work inside spreadsheets and slides, and she asks whether everything must be rebuilt there.

It does not need rebuilding. The routines she saved are skills, meaning complete workflows turned into a one-click action. Anthropic states that every skill already set up in Claude through the desktop or web app works inside the Claude for Excel and Claude for PowerPoint add-ins out of the box. That holds for both kinds she has: personal skills and organization-wide skills.

Anthropic compares this to MCP (Model Context Protocol) connectors, which work inside the add-ins the same way. In practice, she opens either add-in and uses the skills she already has.